**Using corporate credentials instead of a Google password**

Suppose an organization runs Claude Desktop on 3P with in-app Google sign-in but wants staff to authenticate through its own identity provider, such as Okta, Ping, Microsoft Entra ID, or an in-house SAML IdP. This sign-in cannot start at that provider, because it goes to Google's authorization endpoint every time. The reason is that only Google-issued access tokens are accepted by Google Cloud's Agent Platform (formerly Vertex AI). The administrator bridges the two systems by configuring Cloud Identity as a broker.